**Which ip-legal file is YAML and which is prose**

Two files in Anthropic's claude-for-legal ip-legal plugin take different formats. Registrations go in the portfolio register, `portfolio.yaml`, which is YAML. The description of the user's IP practice goes in the practice profile, `CLAUDE.md`, a document the user reads and edits, made of prose and the occasional table. The rule that keeps them apart, "Don't write YAML in the practice profile," is an instruction to Claude in the plugin's cold-start-interview skill.